Fuel iX, TELUS's generative AI platform, gave the company's team access to multiple AI models, and according to TELUS Distinguished Engineer Justin Watts, "Claude became the overwhelming choice." In Anthropic's TELUS customer story, Watts put the platform's volume at 100 billion tokens monthly (tokens being the units of text that models process). Watts also named Claude as the preferred model for some of TELUS's most complex and creative tasks.